# Decision guide: weighing cost and latency for Claude API features

These answers describe the Claude API as of the Claude Cookbook guide "Retrieval augmented generation" (July 2, 2024), whose evaluation questions covered tool use pricing, chain-of-thought prompting and the Developer Console.

**Should this prompt use chain of thought?** Chain-of-thought (CoT) prompting asks Claude to reason step by step before it answers. Two factors matter most:

1. The nature of the task. Ask whether a human would need in-depth thinking to work through it.
2. Latency. Consider the implications of CoT for response time.

Looking only at latency is incomplete, since it never establishes whether the task is complex enough to warrant CoT in the first place.

**Does adding tools change the bill?** The pricing method stays the same: a tool use request is priced like any regular API request. The token count changes, because four sources are added to the normal input and output tokens from which the total cost is calculated.

| Added token source |
|---|
| The `tools` parameter |
| Tool use content blocks |
| Tool result content blocks |
| A special system prompt |

An estimate that counts only the user's message and Claude's text reply misses all four.

**Where could a developer check consumption and limits?** On June 27, 2024, three tabs named Usage, Cost and Rate Limits were released, and together they showed API usage, billing details and rate limits. At that time the place to view rate limits was the Rate Limits tab of the Developer Console.